One product can appear twice in Anthropic's Small Business plugin: once as the owner's own connector and once as the plugin's manifest registration, written `small-business:<name>`. Authorizing either one is enough to satisfy a skill's connector requirement, since both are treated as a single connector. A separate problem is that tool descriptions do not always make clear what parameter shapes a connector needs. Skills handle that by reading the relevant row, ahead of their first call, in the shared file `connector-call-shapes.md`.